**We've moved everyone to SSO on our self-hosted Claude Managed Agents server. Can I switch off the server API key altogether? I assume our admin scripts are unaffected.**

You can switch it off, but check those scripts first. Setting `auth.refuse_server_api_key` to `true` makes the self-hosted Claude Managed Agents server refuse the server API key on every route. As a result, every admin CLI command that takes the key fails.

The setting defaults to `false` and can be set only in the YAML settings file, since it has no environment variable. A value of `true` needs at least one entry in `auth.issuers`, the list of OpenID Connect issuers whose tokens the server accepts. Configure an issuer first, then add this key to the same `auth` block:

```yaml
auth:
  refuse_server_api_key: true
```